**`SdkMcpTool.annotations` (Python Agent SDK)**

`annotations` is the only optional field of `SdkMcpTool`, the Python Agent SDK dataclass for SDK MCP tools created with the `@tool` decorator. It takes a `ToolAnnotations` value and defaults to `None`. Examples of the annotations it can carry are `readOnlyHint`, `destructiveHint`, `openWorldHint` and `maxResultSizeChars`. The other four fields (`name`, `description`, `input_schema`, `handler`) have no default.

```python
annotations: ToolAnnotations | None = None
```